**`PermissionBehavior` and `PermissionRuleValue` (TypeScript Agent SDK)**

`PermissionBehavior` and `PermissionRuleValue` are the two types behind rule operations in the TypeScript Agent SDK's `PermissionUpdate` union. `PermissionBehavior` is a string literal limited to `"allow"`, `"deny"` or `"ask"`. `PermissionRuleValue` is an object describing a single rule; its `toolName` string is required, and its `ruleContent` string can be omitted.

```typescript
type PermissionBehavior = "allow" | "deny" | "ask";

type PermissionRuleValue = {
  toolName: string;
  ruleContent?: string;
};
```